**Line by line: one Claude API call, three printed values (C#)**

The program below makes a single request with the Anthropic C# SDK and prints a rate limit header, a request id and a message id.

```csharp
using System;
using Anthropic;
using Anthropic.Models.Messages;

AnthropicClient client = new();

using var response = await client.WithRawResponse.Messages.Create(new MessageCreateParams   // A
{
    Model = "claude-opus-5-6",
    MaxTokens = 1024,
    Messages = [new UserMessageParam { Content = "Name a prime number." }],
});

if (response.TryGetHeaderValues("anthropic-ratelimit-requests-remaining", out var values))  // B
{
    Console.WriteLine(string.Join(", ", values));
}
Console.WriteLine(response.RequestID);              // C

Message message = await response.Deserialize();     // D
Console.WriteLine(message.ID);                      // E
```

**A.** `WithRawResponse` sits after `client` and before `Messages`. It makes the call return the raw response, meaning the HTTP response itself. The variable is declared with `using var`, and the argument is a normal `MessageCreateParams` with `Model`, `MaxTokens` and `Messages`.

**B.** The API's rate limit headers share the `anthropic-ratelimit-` prefix. `TryGetHeaderValues` takes a header name and fills `values`, which `string.Join(", ", values)` turns into one printable string.

**C.** The request id needs no header lookup, since the raw response offers it as the `RequestID` property.

**D.** Awaiting `Deserialize()` produces the `Message` object that an ordinary call would have returned. No second request is made for it: headers, request id and parsed body all come from the call at A.

**E.** `message.ID` is the message's own identifier. It is a separate property on a separate object from `response.RequestID`, so a log line that records both should label them differently.